The `restock` skill in Anthropic's Small Business plugin lists the owner phrases that call for it. They are "what do I need to reorder," "am I going to run out," "restock," "we keep running out of filters," "draft a PO for my supplier," and "how much cash is sitting in the warehouse." The list covers questions about running short, requests for a purchase order (PO), and questions about money tied up in stock.